Adding SumUp online checkout to a site or app can involve the Checkout Widget, the Checkouts API, the React Native SDK or the Swift Checkout SDK, along with webhooks and alternative payment methods. Developers working with Claude can find reference documentation for all of these online options inside the SumUp plugin, which is listed in the Claude plugin marketplace.